# How to start a Claude Code team on Sonnet 5 and keep Default on the allowlist

**1. Choose the starting model.** Set `model` to `claude-sonnet-5`. This key decides only which model is active as a Claude Code session begins. A user can still open `/model` and choose the Default option, and Default goes to the system's runtime default whatever `model` says, unless `enforceAvailableModels` or the version-blocking keys `deniedModels` and `availableModelsMatch` apply to it.

**2. Narrow the picker.** List the permitted models in `availableModels`, and set `enforceAvailableModels` to `true` in managed settings so that the list covers Default too.

**3. Pin the alias.** Model aliases are short names such as `sonnet`. Four environment variables decide what the aliases resolve to: `ANTHROPIC_DEFAULT_SONNET_MODEL` for `sonnet`, `ANTHROPIC_DEFAULT_OPUS_MODEL` for `opus`, `ANTHROPIC_DEFAULT_HAIKU_MODEL` for `haiku` and `ANTHROPIC_DEFAULT_FABLE_MODEL` for `fable`. They also decide which version the account-type default uses.

The finished managed settings look like this:

```json
{
  "model": "claude-sonnet-5",
  "availableModels": ["claude-sonnet-5", "haiku"],
  "enforceAvailableModels": true,
  "env": {
    "ANTHROPIC_DEFAULT_SONNET_MODEL": "claude-sonnet-5"
  }
}
```

Sessions begin on Sonnet 5, the picker offers only Sonnet 5.x and Haiku, and Default resolves to a model on the allowlist. Without `enforceAvailableModels` or the `env` block, someone who selects Default receives the runtime default, not the version named in `model`.

**4. Decide whether step 3 is needed.** If limiting users to certain model families is the whole goal, `enforceAvailableModels` does the job with no `env` block. Include the block when the exact version behind a permitted alias such as `sonnet` matters as well.